Reusing a bucket changes how you confirm an Enterprise Frontier Safeguards (EFS) setup on Claude Platform on AWS, where EFS is in beta. Say a support workspace already sends data to your bucket and you select that bucket for a new research workspace. Objects arriving there can't show that the research workspace's selection is in effect. Before routing real requests to it, ask your Anthropic account team. The setting involved is **Sealed Safety Data storage**, which determines where Anthropic sends encrypted prompts, responses and model reasoning.